**One developer is asked to sign in, and another is not**

On their first day at an agency, Jonas and Mei both run `claude` in a terminal. Jonas is sent to his browser to sign in. Mei only answers a question about a key and goes straight to work. Jonas suspects that his setup is broken.

Both experiences are normal for Claude Code. It prompts for login on first use, and Claude subscription and Claude Console accounts complete authentication in the browser by following the prompts. Claude Code stores the login afterwards.

Mei had set the `ANTHROPIC_API_KEY` environment variable. In that case Claude Code asks whether to use the key, and if the user approves it, Claude Code skips the login prompt. Both conditions are needed: the variable must be set, and the key must be approved.